Cloudglue is a plugin listed in the Claude marketplace and made by Aviary Inc. It lets users analyze, search, and extract structured data from video collections, and it does this work through Cloudglue's video understanding platform. The marketplace listing offers an "Add to Claude" option for the plugin and names Aviary Inc. as its maker.